**So does the social-content-engine skill just paste my Shopify description field into the caption?**

No. In Anthropic's small-business plugin, the social-content-engine skill does treat the Shopify `body_html` field, which holds the product description, as the raw material for a post's benefit line. However, its Shopify reference tells Claude to strip out the HTML tags first and states that raw HTML must never be pasted. The field is something Claude draws from when writing the benefit line, and its markup is kept out of the published text.